**Session sits idle on a Mac with no error**

*My self-hosted Claude Managed Agents session has a memory store attached, and on my Mac it just stays idle. No error event at all. Also, `mkdir /mnt` won't work. What's going on?*

Those symptoms match a Mac that lacks the memory setup. The macOS root volume is read-only, which is why `mkdir` cannot make `/mnt`. With nowhere to create the store's directory, the worker fails the work item, and the session remains idle without emitting an error event. The fix requires administrator rights: create `/System/Volumes/Data/mnt/memory` on the writable data volume, then add an `/etc/synthetic.conf` line so macOS provides `/mnt` as a symbolic link to `/System/Volumes/Data/mnt`. The feature is in beta.